**Routing `@`-mentioned files through PreToolUse hooks in Claude Code**

By default, files mentioned with `@` enter a Claude Code prompt without a tool call, bypassing PreToolUse hooks. Starting with Claude Code v2.1.299, that insertion can be switched off. Claude receives just the paths plus a note to open them with its file tools, and matching PreToolUse hooks fire if it follows through. The switch is `CLAUDE_CODE_DISABLE_FILE_MENTIONS=1`, honored in the shell, user settings, and managed settings. Placing it in project or local settings has no effect.